**Q: My phone buzzes with Claude Code permission prompts while I'm sitting at my desk reading code. Can Remote Control hold those pushes whenever I'm at the computer?**

Yes, outside server mode (the mode in which `claude remote-control` serves sessions). Claude Code already skips pushes while you type in the connected terminal. To also skip pushes for permission prompts and questions any time you're at the machine, set the `CLAUDE_CLIENT_PRESENCE_FILE` variable to a marker file path, with a placeholder path shown here:

```
CLAUDE_CLIENT_PRESENCE_FILE=/path/to/marker-file
```

You also have to arrange for the file to track your presence. Configure a screen-lock listener or similar tool to create the file when your screen unlocks and delete it when your screen locks.